**Am I right that the functions in Clinical Trial Forecast's `simulate.py` are supposed to be named after trial steps instead of generic helper names?**

Yes. The simulation brief in the Clinical Trial Forecast skill, part of Anthropic's anthropics/life-sciences repository, asks that every function in `simulate.py` be short and be named for what it does in the trial. It gives four examples of such names: `sample_epistemic`, `simulate_trial`, `analyze_trial` and `program_success`. The list in the brief ends with an ellipsis, so these illustrate the naming style and other names in the same spirit are allowed. The rule covers every function in the script.